**Terminal Value Check in the initiating-coverage skill**

The Terminal Value Check is the fifth sanity check in Task 3 (Valuation Analysis) of the initiating-coverage skill in anthropics/financial-services. Terminal value is the part of a discounted cash flow valuation that covers the years after the projection period. The check asks whether it is below 60-70% of total enterprise value. If the share is greater than 70%, the skill warns that the projections may not be long enough.